Monitoring code that watches a Claude Managed Agents (beta) session stream for `agent.tool_use` or `agent.thread_message_sent` will miss the moments when the agent consults another model for guidance. The input to such a consultation is composed by the platform, which leaves the agent with nothing to send. One place does show `agent.thread_message_sent`, carrying the advice: the event list of the consultation's own thread. That is the advisor thread, named `anthropic.advisor`, part of a feature unavailable on Amazon Bedrock.